Getting a demanding result out of Claude by prompting alone can mean long explanations followed by round after round of revision, because the references, checks and standards behind the work must all be conveyed in the chat. Packing those materials together ahead of time removes that effort and lifts the quality of the result. Skills are the Claude feature for this: one skill can carry a proven methodology, quality standards, a validation framework and a full reference library.